**Who can turn on Claude's managed PR reviews, and where**

Enabling managed pull request reviews takes an Owner of the Claude organization (Team or Enterprise plan), and sometimes a second person. When the Claude Owner lacks ownership of the GitHub organization, someone who does own it has to install and link the Claude GitHub app beforehand. Setup otherwise covers installing that app, selecting which repos are watched, and picking the review timing. All of it begins in the Claude Code admin settings, under the Code review section, with the switch labeled "Allow code review" that starts Code Review setup.